**Two calls to read what a memory used to say**

Reading an earlier wording of a memory in Claude Managed Agents (beta) takes a lookup and a fetch. The lookup lists the memory's versions, which are snapshots of each change, and supplies an ID. The fetch returns those same list fields along with the full `content` body (`Content` for C# and Go). In Python the fetch is `memory_versions.retrieve`:

```python
versions = client.beta.memory_stores.memory_versions.list(store.id, memory_id=mem.id)
version_id = versions.data[1].id
version = client.beta.memory_stores.memory_versions.retrieve(
    version_id, memory_store_id=store.id
)
print(version.content)
```